**Q: I assumed a shared Claude plugin was my own copy, so I wanted to tweak one of its skills. Why can't I edit it? And do I need a fresh copy when the author changes it?**

Sharing doesn't give you an editable copy. On Team and Enterprise plans, a plugin that a colleague shares with you in Claude is view-only: you can enable it and use it, but its contents are locked to you. To change how it works, either ask the person who built it or build your own version.

You don't need to request new copies. When the owner updates the plugin, you automatically receive the updated version the next time you use it.